The header `anthropic-beta: managed-agents-2026-04-01` names the Managed Agents beta in Anthropic's curl example for creating a deployment with `POST /v1/deployments`. Its value is the same in all three variants of that example: the direct Claude API, Claude Platform on AWS, and Google Cloud (Anthropic managed). In curl it is written as one option:

```bash
-H 'anthropic-beta: managed-agents-2026-04-01'
```